**One CRM of record in the Small Business plugin**

Anthropic's Small Business plugin, kept in the GitHub repository anthropics/knowledge-work-plugins, gives Claude skills for finance, sales, marketing, operations and hiring. Its shared file small-business/shared/crm-of-record.md governs how those skills read customer relationship management (CRM) data. The file applies to the CRM the same rule that the plugin applies to the ledger: "a business has one CRM, and skills read it — not two blended together."

The rationale lies in what goes wrong after a merge. Combining two CRMs yields duplicate contacts, pipeline that is counted twice, and a call list on which the same person appears twice.

No vendor is favored. HubSpot, Monday.com, Salesforce and Zoho CRM are peers, and whichever one is connected becomes the CRM of record. When two are connected, the owner names one through the multiple-choice question in Step 5 of the router, the part of the plugin that picks a skill from a plain-English request. The skill then says which CRM it is using and reads only that one for the lead pool and the pipeline totals.

Two checks accompany the rule. The first concerns identity: the organization must be verified before any record contributes to an answer. In Zoho CRM, `getOrganization` returns the company name, and a name that doesn't match the business being worked for means the skill should stop and say so instead of reporting another company's pipeline.

The second check concerns availability. The file states that "An auth banner is not an outage." A skill that sees an authentication banner is told to probe with one cheap read first, and only after that to declare the CRM unavailable and fall back to CSV.